`provider_config.gcp` is the Google Cloud block of `anthropic_external_key`, the resource in the Anthropic Terraform provider that manages an organization's CMEK external key config. It has a single field, `key_name`, a string holding the full resource name of the Cloud KMS key. A Google Cloud key's provider and `key_name` can never be changed.

```terraform
provider_config = {
  gcp = {
    key_name = "<key_name>"
  }
}
```